A platform engineer at an asset manager is reviewing plugins before the firm's analysts install them. Marcus has reached the command that deals with upcoming events for the companies the analysts track, and he wants to know what it actually asks Claude to do.

The command is `catalysts`, part of the equity-research plugin in Anthropic's anthropics/financial-services repository on GitHub. It hands the work to a skill named `catalyst-calendar`. The instruction reads:

```
Load the `catalyst-calendar` skill to build or review upcoming catalysts across the coverage universe.
```

Marcus can take three points from that line. Claude is told to load the `catalyst-calendar` skill, the job may be either building or reviewing, and the scope is the coverage universe, meaning the set of companies the team covers. The instruction looks forward, since it names upcoming catalysts.